**Troubleshooting: 404 on a message thread continue request**

*Applies to:* message threads in the Claude Messages API (beta header `message-threads-2026-08-12`), where a continue request sends new messages and a `previous_message_id` in place of the full conversation.

*Symptom:* the continue request returns a 404 error.

*First check:* read `error.details.error_code`. The value `thread_not_found` means that the API cannot continue the thread. A request naming a model that does not exist also returns 404, so confirm the code before resending anything. The response gives no reason, so work through the possible causes.

*The previous response is unavailable*
- The thread expired.
- The turn was served but never stored, as happens with a response ending in a tool call that `max_tokens` cut off.
- A fallback model wrote the response.
- The response is still generating.
- The response contains a `compaction` block. The same error occurs when the new messages contain a `compaction` block that has a summary.

*The sender changed*
- The request comes from another organization or workspace.
- The user or service account differs from the one that created the thread. A thread made with a workspace key (legacy) stays with that key.
- On Claude Platform on AWS, sign every request with credentials for the IAM role or IAM user that created the thread.

*The new messages don't fit the stored conversation*
- They contain the first image in a conversation that had none.
- With async tools, they contain a `tool_result` block with `status: "running"`, or a later `tool_result` block for such a call.

*Usual fix:* replay, which means sending the full conversation in a new create request with `system` and `tools`. Include the async tool results there, because a create request accepts every result that a request without `thread` accepts. A block of that kind in a later request can trigger the error again, even immediately after the replay.